Game studios license an editor plugin in which designers type requests such as "make this door open when the player holds the key" and paste the resulting script into their level. The plugin's maker, building on Claude Platform, reasons that a tool used for game scripts must be a narrow one.

This plugin is a coding assistant, a typical promptable offering. Promptable means that end customers (the builder's own customers) give Claude open-ended instructions and get open-ended output. Here they ask for anything in their own words and receive the code Claude writes. Neither a system prompt nor a single-field focus changes that while requests are free-form and answers arrive as written.

The consequence appears when the maker offers Enterprise Frontier Safeguards (EFS): each studio has to be eligible for EFS when first served with it. Other studios can still be served with standard data retention and human review.